**Stopping members from reconfiguring Claude in a Slack channel**

Members of a Slack channel can adjust Claude Tag themselves unless an admin setting prevents it: they can write instructions through the Configure link and alter **How Claude participates**. Anyone, whether Owner, channel manager, or member, can also ask Claude in a thread to switch the channel's default model. One scope setting closes those two member edits and the in-thread model request. It is called **Channel member edits**, and the value that turns them off is **Block**.